One `code_execution` entry in the `tools` list of a Claude API request unlocks two sub-tools automatically. `bash_code_execution` runs shell commands. `text_editor_code_execution` views, creates, and edits files, which includes writing code. The response's `server_tool_use` blocks, which record the commands Claude ran, carry these sub-tool names:

```json
{
  "type": "server_tool_use",
  "id": "srvtoolu_01B3C4D5E6F7G8H9I0J1K2L3",
  "name": "bash_code_execution",
  "input": {"command": "ls -la | head -5"}
}
```